Inside an email-drafting browser extension sits a hand-typed table of input and output limits for each Claude model. Whenever the team adds a model, someone has to update the table, and last month a stale row caused a bug.

The Models API on Claude Platform can supply those values instead. On March 18, 2026, it gained model capability fields on both of these endpoints:

```
GET /v1/models
GET /v1/models/{model_id}
```

From that date, each began returning `max_input_tokens`, `max_tokens`, and a `capabilities` object. The purpose of the change was to let developers query the API to discover what each model supports.

The extension's backend could call `GET /v1/models/{model_id}` for the model in use and read its limits from `max_input_tokens` and `max_tokens`. It could check the `capabilities` object before offering a feature, and the hand-typed table could be deleted.